# How to turn on optional session features after applying the HIPAA configuration

These steps are for an Owner of a Claude Enterprise organization with the HIPAA configuration applied. That setting places Claude Code (local mode) and Cowork (local mode), which are sessions on a member's own computer, under the Business Associate Agreement (BAA). Turning a feature on does not make it covered, so check coverage at each step before members use it with protected health information (PHI).

1. **Give Cowork web search.** Open **Organization settings > Capabilities** and turn on **Web search**. Claude Code needs no such step because search is already available there. The BAA covers web search in both products.

2. **Decide on "Automatically approve" mode for Cowork.** This permission mode lets Claude act with fewer approvals from the member. It is off until you turn it on, also under **Capabilities**, and it is covered. Cowork's "Skip all approvals" mode is not available, and no setting enables it.

3. **Decide on bypass permissions mode.** In the terminal and the Code tab it is available by default and covered, and managed settings can turn it off. Covered means only that the BAA applies, and allowing the mode is your organization's decision.

4. **Enable dynamic workflows if teams need them.** They run many subagents from a script, they are covered, and they stay off until you turn them on in **Organization settings > Claude Code**.

5. **Check fast mode on that same page.** Fast mode in Claude Code is in research preview and is not covered. It is off until an Owner turns it on, but applying the HIPAA configuration leaves this setting as it was. If someone enabled it earlier, either turn it off or tell members to keep PHI out of it.